**Rethinking an early compaction threshold**

A harness may condense its conversation history at a low threshold to keep spending down. On Claude Fable 5.1, that choice can trade intelligence for cost on poor terms, so it is worth testing thresholds that trigger later. The reason is the model's cache read price, the charge for tokens served from the prompt cache: $0.25 USD per million tokens, or 2.5 percent of what Claude Fable 5.1 charges for input. Cache read prices differ by model, so this figure should not be applied to other Claude models.